The URL `https://api.anthropic.com/v1/organizations/usage_report/claude_code` is the address of the Claude Code Analytics Admin API, available on the Claude API. Requests sent there track Claude Code usage, productivity metrics and developer activity for a whole organization. The endpoint needs Admin API credentials and returns the metrics for the day given in `starting_at`:

```bash
curl "https://api.anthropic.com/v1/organizations/usage_report/claude_code?\
starting_at=2025-09-08" \
  -H "anthropic-version: 2026-10-21" \
  -H "x-api-key: $ANTHROPIC_ADMIN_KEY"
```